Error handling for page retrieval on Claude Platform has ten cases to cover, and grouping them helps. Problems with the address give `invalid_tool_input`, `url_too_long`, `url_not_allowed`, or `url_not_in_prior_context`. Problems with the content give `unsupported_content_type` or `content_too_large`. Exceeded limits give `too_many_requests` or `max_uses_exceeded`. An HTTP failure gives `url_not_accessible`, and an internal error gives `unavailable`. Together these make up the full list of error codes for the web fetch tool.